For Claude apps gateway to sign Amazon Bedrock requests per developer with `assume_role` (Claude Code v2.1.281 or later), permission is set on both sides: the new role trusts the gateway's task role, and the task role is allowed `sts:AssumeRole` on the new role's ARN. The new role also gets the same Bedrock invoke policy as the task role. In the example AWS deployment, Terraform expresses this as one `aws_iam_role` and two `aws_iam_role_policy` resources, placed beside the task role:

```hcl
resource "aws_iam_role" "bedrock_user" {
  name = "claude-gateway-bedrock-user"
  assume_role_policy = jsonencode({
    Version = "2012-10-17"
    Statement = [{ Effect = "Allow", Action = "sts:AssumeRole", Principal = { AWS = aws_iam_role.task.arn } }]
  })
}
resource "aws_iam_role_policy" "task_assume_bedrock_user" {
  role   = aws_iam_role.task.id
  policy = jsonencode({
    Version = "2012-10-17"
    Statement = [{ Effect = "Allow", Action = "sts:AssumeRole", Resource = aws_iam_role.bedrock_user.arn }]
  })
}
resource "aws_iam_role_policy" "bedrock_user_invoke" {
  role   = aws_iam_role.bedrock_user.id
  policy = aws_iam_role_policy.bedrock_invoke.policy
}
```